# Troubleshooting: no diagnostics after installing a Claude Code code intelligence plugin

**Symptom.** You installed a code intelligence plugin, which connects Claude Code to a language server that reports errors in your code, but the conversation never mentions diagnostics.

**Is this a terminal session?** Claude Code doesn't start plugin language servers in cloud sessions, so no diagnostics appear there.

**Has Claude edited a matching file yet?** The server first starts when Claude edits a file with one of the plugin's extensions. To trigger it, ask Claude to introduce a type error in a file of that language and then fix it. A working server produces this line beneath the edit that added the error:

```
Found N new diagnostic issues in M files (ctrl+o to expand)
```

**Is the binary missing?** When that line doesn't show up, run `/plugin` and open the **Errors** tab. Look for a row like this one:

```
Executable not found in $PATH: "<binary>"
```

The name in quotes is the language server binary that you need to install.

**What happens after the fix?** That depends on where the binary landed:

- If its directory is on the `PATH` of the shell you started `claude` from, stay in the session. Claude Code makes another attempt the next time Claude edits a matching file.
- If its directory isn't on that `PATH`, the current session won't find it. Start a new session from a shell whose `PATH` includes the directory.